**Input schema: text editor tool versus other tools**

An input schema describes the parameters that a tool accepts. For other tools on the Claude API, the developer provides it. The text editor tool (`str_replace_based_edit_tool`, type `text_editor_20250728` for Claude 4 and later models) works differently: its schema is built into Claude's model and can't be modified. Fields such as `command`, `path`, `old_str` and `new_str` are therefore fixed, and the application's code has to read them under those names.